A brand designer at a small firm wants every deck Claude builds to start from the company's slide template and carry its logo. She isn't sure where those files should sit in the package she is assembling for Claude.

The skill-creator skill, part of the financial-analysis vertical plugin in Anthropic's financial-services GitHub repository, answers this. A skill is a self-contained package with a required SKILL.md file and optional bundled resources. One resource folder, `assets/`, holds files that are not intended to be loaded into context but are used within the output Claude produces.

The test for including the folder is whether the skill needs files that will appear in the final output. Her template and logo pass that test, since they end up in the finished deck rather than informing Claude's reasoning. She places both under `assets/` in the skill's directory.